**Why a repository can override your cloud environment pick**

Suppose you chose an Anthropic-hosted cloud environment in your Claude Code user settings, yet cloud sessions started from one repository use a different one. A likely cause is that the repository's project settings name another Anthropic-hosted environment. IDs beginning with `env_` are accepted in every settings file and obey ordinary precedence, under which the project value wins over the user value. The key to look for in `.claude/settings.json` is `remote.defaultEnvironmentId`. Only `env_` IDs override this way, since Claude Code disregards self-hosted `ccpool_` IDs from a repository.